# Three failed Create Workspace calls, three different next steps

A platform team at an organization using Enterprise Frontier Safeguards (EFS, in beta) applies a policy for new workspaces. The policy requires customer-owned storage, meaning a bucket in the organization's own cloud account, for every new workspace that keeps Sealed Safety Data. The team creates workspaces through the Admin API with its Amazon S3 bucket attached in `inference_data_privacy`. Three calls return errors.

**Case 1: `authorization_check_unavailable`.** The workspace wasn't created. The response has a `Retry-After` header, so the team waits that many seconds and sends the request again.

**Case 2: `grant_required`.** Again there's no workspace. Anthropic had approved only specific workspaces, and a new one falls outside that approval. What comes next depends on whether the organization has Legacy Zero Data Retention (ZDR). If it does, the team contacts its Anthropic account team. If it doesn't, the team creates the workspace without a bucket, asks the account team to have it approved, and attaches the bucket afterward.

**Case 3: `workspace_created_incomplete`.** This response differs from the others, because the workspace now exists. The team must not repeat the request.

The first question for any such error is whether a workspace came into being:

| Code | Workspace created? |
| --- | --- |
| `approval_required` | No |
| `baa_confirmation_required` | No |
| `human_review_on_with_external_storage` | No |
| `transcripts_storage_required` | No |
| `authorization_check_unavailable` | No |
| `grant_required` | No |
| `workspace_created_incomplete` | Yes |

The first four codes in the table also occur on requests that attach a bucket to an existing workspace, and they have the same meaning there.